The National Domestic Workers Alliance's AI principles were ratified by its national assembly and shaped Ask Aya, its Claude-based support tool. Chief Strategy and Impact Officer Alistair Stephenson summarized them in Anthropic's case study: "One principle was simply: AI must enhance and not degrade the quality of work." He added, "Human-centered care must be at the heart of everything." The principles also required that the tool protect worker privacy, stay opt-in, and remain worker-governed.